Staff at Anjali's research institute confirm logins by tapping "approve" on their phones or typing a six-digit code from an app, and a few sign in by clicking a link sent to their inbox. She administers the institute's Specialized Access grant in Anthropic's Cyber Verification Program and needs to know which methods can stay.

None of them can. Specialized Access requires phishing-resistant multi-factor authentication, consistent with the CISA fact sheet "Implementing Phishing-Resistant MFA" and NIST SP 800-63B-4. Three methods qualify: a FIDO2/WebAuthn security key, a passkey (on the device or in a password manager), or a smartcard/PIV. SMS, voice, emailed codes, authenticator-app codes, and push approvals do not qualify. Email magic-link sign-in must be disabled, so Anjali turns off the inbox links as well as replacing the app codes and push approvals.